Amira finds the colored keywords in Claude's code samples hard to read on her terminal background. A coworker told her to press `Ctrl+T` in Claude Code, but doing so at the prompt only showed and hid Claude's to-do checklist in the status area.

The coworker named the right key and left out the place. `Ctrl+T` toggles syntax highlighting for code blocks only inside the `/theme` picker menu. Amira types `/theme` to open the picker and presses `Ctrl+T` while it is showing. That toggle controls whether code in Claude's responses uses syntax coloring.

To bring the colors back later, she opens `/theme` again and presses `Ctrl+T` once more. Outside the picker, the key does not change highlighting in Claude Code.